**Q: I'm sketching screens for a Zoom App that guests will also open. How many versions of the interface should I plan, and what goes in each one?**

The UI pattern in the Guest Mode example of the Zoom plugin (in Anthropic's knowledge-work-plugins repository) uses three tiers, each rendered by its own function. `showGuestView()` gives guests read-only or minimal content and a button labelled "Authorize App". `showLimitedApp()`, shown to Zoom users who haven't authorized the app, offers more content than guests get, still restricted, with a button labelled "Authorize for Full Access". `showFullApp()`, shown to authorized users under the heading "Full App Access", makes all features available. Both restricted views give their button the ID `authorize-btn`.